The **Claude Ship** page, at https://claude.ai/admin-settings/claude-ship, is where messages can appear while you set up PR Steward, the Claude Code feature that watches GitHub pull requests. Its messages cover setup problems such as a GitHub connector that isn't enabled, a GitHub account without write access to a repository, billing setup that is temporarily unavailable, and PR Steward not watching any repositories yet.